**Where exactly is the line? My Claude API request has four assistant messages in it, and I can't tell which one Claude Mythos Preview objects to.**

Look at the final message. On Claude Mythos Preview, and on Claude 4.6 and later models, the restriction covers one position only: the last assistant turn. If your request closes with a partial assistant message that you wrote for Claude to continue from, that is a prefilled response, and these models answer it with a 400 error.

The assistant messages that sit elsewhere in the conversation are not affected, so you can leave those in place. In your case, remove the trailing fragment and move whatever it was meant to accomplish into an instruction, for example in the system prompt or the `user` message.